**I want to check my Claude batch request IDs locally before submitting. What exactly are the rules?**

In the Message Batches API, each request's `custom_id` must be unique, between 1 and 64 characters long, and made only of alphanumeric characters, hyphens and underscores. The pattern is `^[a-zA-Z0-9_-]{1,64}$`. So `order_77-b` passes, while `order 77`, `order:77` and an empty string do not. The regular expression can't detect duplicates, so test uniqueness separately. In plain Python:

```python
import re

pattern = re.compile(r"^[a-zA-Z0-9_-]{1,64}$")
ids = ["order_77-a", "order_77-b"]

assert all(pattern.fullmatch(i) for i in ids)
assert len(ids) == len(set(ids))
```

If you build IDs by joining several fields together, watch the 64-character ceiling and pick `-` or `_` as the separator.